Personal Finance in Claude can draw on a user's linked accounts, and that affects what a shared chat reveals. If Claude used those accounts in the conversation, the shared snapshot displays the user's messages and Claude's responses, including any figures taken from the accounts. A chart or artifact that Claude made can appear in the snapshot too, with its figures visible.